**I'm writing a runbook for putting our Kubernetes dispatcher behind a different proxy, ahead of upgrading self-hosted Claude Managed Agents from 0.16.0. What is step one?**

Step one is stopping the dispatcher, the component that manages sandboxes. Follow the "Stop running work" procedure through its step 3, which stops the dispatcher and its sandboxes, and leave your servers running. You'll read a session through the new proxy next, as a test.

The order protects your data. If the dispatcher's proxy or `ANTHROPIC_BASE_URL` changes while it runs, it can delete sessions' files. Keep it stopped until the test read returns `200` and any new dispatcher settings have applied. The same sequence covers a change of server address, and it applies to upgrades from 0.16.0 or earlier.